`docs.example.com` as an entry in `allowed_domains`, a domain filter on the Claude API's web search and web fetch tools, returns results from that subdomain only. Neither `example.com` nor `api.example.com` is included. The broader entry `example.com` takes in its subdomains automatically, `docs.example.com` among them. Adding a path narrows things for web search, where `example.com/blog` matches `example.com/blog/post-1`. Web fetch looks at the domain alone, so an entry with a path never matches one of its URLs.